# Decision guide: stream web search requests to Claude, or send them as a batch

A trade newsletter uses Claude's web search tool for two jobs. Editors ask questions in a chat window, and once a week the team refreshes short profiles of several thousand companies. The tool works in streamed Messages API requests and in the Message Batches API, so each job needs a choice.

**Stream the editors' chat.** With streaming enabled, search events arrive as part of the response stream. The interface has to allow for one gap: after the search query has streamed, nothing arrives while the search runs, and then the results appear. That pause is normal.

**Batch the weekly refresh, with slack in the schedule.** Batch requests can include the web search tool. To protect shared capacity, the Batches API throttles web search requests for each organization, so a large batch that searches heavily might need more time to complete. Before promising a delivery time, check the organization's web search rate limit on the Rate limits page of the Claude Console (https://platform.claude.com/spending/rate-limits). If the limit is too low, that page is also where to contact sales for a higher one.

**Leave the search fee out of the choice.** A web search call is priced identically in a batch and in a regular Messages API request.

**Budget tokens by conversation length.** Both jobs pay standard token costs for search-generated content in addition to the search fee. Results count as input tokens as Claude continues to search within a turn, and also in later turns. An editor's long chat therefore counts its early results as input again with each follow-up, while a profile finished in one turn has no later turns to add that cost.